**Choosing a setting to switch dynamic workflows in Claude Code**

The right key depends on who the change is for. A person who wants dynamic workflows on or off for themselves, departing from their plan's default, should set `enableWorkflows`. Shutting dynamic workflows off for everyone calls for `disableWorkflows` instead. Either Claude Code key may be written in `~/.claude/settings.json`, `.claude/settings.json`, `.claude/settings.local.json`, or managed settings.